"Manual cache control" names the Claude API prompt caching technique of attaching `cache_control` to specific content blocks. It exists for fine-grained control. The recommended alternative, automatic caching, puts `cache_control` at the top level of the request and caches the last cacheable block; the manual technique has the developer mark the blocks instead. A marked system prompt block in the TypeScript SDK looks like this:

```typescript
system: [
  {
    type: "text",
    text: "You are an expert on this travel guide...",
    cache_control: { type: "ephemeral" },
  },
],
```